An engineer at a publishing house has an editing agent that moves through a manuscript chapter by chapter. She knows the best moment to shrink the history: right after a chapter closes. Waiting for the conversation to reach some token count would place the summary at an arbitrary point in the work.

Compaction on the Claude API compresses content that is still relevant but too bulky to keep verbatim. In its trigger-based form, enabled by `{"type": "compact_20260112"}` in `context_management.edits`, the API summarizes older turns after the conversation crosses a threshold, 150K input tokens by default with a 50K floor.

Compaction also has an on-demand form, which is in beta. There the developer requests the summary directly instead of waiting for a token trigger to fire. That form matches the engineer's goal, because her code chooses when the summary is made.